# Troubleshooting: shell commands in Claude Desktop Code sessions cannot reach any host

**Symptom.** After an MDM profile or registry policy for Claude Desktop arrives on a device, shell commands in Code sessions stop connecting to every host.

**Cause.** Two conditions hold together. The profile leaves the local configuration in place, as a profile with only app-behavior keys (update, restart, or proxy keys, for example) does, and the user has never changed **Allowed egress hosts** from **Not set**. Under those conditions Claude Code's sandbox switches on where it can run, and no host is reachable from a shell command.

**Fix on the device.** The user supplies the hosts:

1. Open the macOS menu bar, or on Windows and Linux the application menu ☰ at the top-left of the login screen, and choose **Help → Troubleshooting → Enable Developer Mode**.
2. Choose **Developer → Configure Third-Party Inference…** to open the in-app configuration window.
3. Under **Capabilities > Allowed egress hosts**, add each host that the shell commands need.

**Fix from the administrator's side.** A profile that holds the complete configuration names the hosts itself through `allowedEgressHosts`, so the user has nothing to enter.

**A fix that makes things worse.** Adding `allowedEgressHosts` to a profile or policy that sets no connection (no inference provider or bootstrap keys, for example) breaks the device. That key turns the profile into a replacement for the user's configuration, and because the profile has no connection of its own, Claude Desktop starts with nothing to connect to. Use the key only in a profile that also sets the connection.